**Skill IDs have no guaranteed format or length**

A program that checks Claude API skill identifiers against a hard-coded length or pattern could break later, because both the format and the length of these IDs may change over time. The caveat applies to the string that uniquely identifies a skill when one of its versions is deleted. That string is the `skill_id` path parameter in `DELETE /v1/skills/{skill_id}/versions/{version}`, the Delete Skill Version endpoint in the beta API reference.